On course-registration morning, a university's advising chatbot on the Claude API answers most students quickly, but a few wait many times longer than the team's goal. Those slow conversations aren't harder than the others. The logs show 429 errors followed by repeat attempts.

Here the tail comes from the client and the rate limit rather than the model's work. Two checks apply. First, compare the SDK client's timeout and retry settings with the latency target, and confirm which errors get retried. A timeout longer than the target, or several retries in sequence, can carry a request well past it. Second, keep rate-limit headroom, meaning spare capacity below the limit at peak traffic, so that retries after 429 errors don't become the slowest part of the latency distribution. The team should size that headroom against registration-morning load rather than an average day.